Catalog work on TikTok Ads is covered by six tools in one plugin for Claude. The shortest name is `catalog_get`. The other five insert a term between prefix and suffix: feed in `catalog_feed_get`, overview in `catalog_overview_get`, product in `catalog_product_get`, set in `catalog_set_get`, and video package in `catalog_video_package_get`. These catalog tools are listed on the Claude marketplace page of the TikTok for Business plugin.